**Choosing the model behind Claude Code's auto mode classifier**

In Claude Code's auto mode, a classifier makes decisions about tool calls, and that classifier can be client-side or server-side. Picking the model for the client-side one became possible in version 2.1.302, released October 16, 2026. Server-side auto mode keeps its model whatever is picked this way. The environment variable that makes the choice is `CLAUDE_CODE_AUTO_MODE_MODEL`.